How long will Claude need this file? A PHP developer who wants an upload to expire has to answer that before sending it to the Claude Files API, because a file's expiry cannot be adjusted after the upload. An expiry of one hour stays one hour even if the work runs longer, and a message referencing the expired file fails. The choice is made with `expiresInSeconds` in the `$client->files->upload()` call of the Anthropic PHP SDK, version 0.43.0 or later with no beta header, using a whole number between 3,600 and 7,776,000 seconds.